# Support reply: "My follow-up request is rejected after the first tool call"

**The question.** "Our Python SDK service calls `claude-opus-5-6` on the Claude API with `code_execution_20260120` and a database tool that Claude calls from its own code. We store only the message history between requests. The first request works, and the one carrying our tool result is rejected. We never had to send a container before."

**The reply.** You are using programmatic tool calling, where Claude's script runs in a code execution container and stops whenever it calls your tool. The first response told you it had stopped: `stop_reason` was `"tool_use"`, and `content` held the script (the `input.code` of a `server_tool_use` block named `code_execution`) along with a `tool_use` block for the waiting call. Outside `content`, and therefore outside what you stored, was this object:

```json
"container": {
  "id": "container_xyz789",
  "expires_at": "2026-01-20T14:30:00Z"
}
```

On most requests the ID is optional. Sending it keeps state, and leaving it out gives the request a new container. A request sent while a programmatic call is waiting for your result is the exception, and the API rejects it when the ID is absent. Save the `id` with the history and pass `container="container_xyz789"` to `client.messages.create`.

Once that works, do not schedule your reply against `expires_at`. The waiting call times out after about 4 minutes and raises a `TimeoutError` inside Claude's code. That clock starts when the code makes the call, so some of it has already run by the time you see the response. The `expires_at` on the paused response is later than the timeout, which rules it out as a deadline. It also does not report the container's 30-day limit, because it is a shorter rolling time.